An origin is the fixed string that identifies one organization's Access Transparency transparency log (beta, read through the Compliance API). Its form is `axt.anthropic.com/<your organization UUID>`, and it never changes for the life of the organization. Every child organization has an origin of its own, a log of its own and a saved checkpoint of its own. A checkpoint is the signed statement that commits to all log entries so far through a Merkle tree hash. Reading the children's logs with a parent-organization key leaves all three distinct per child.